Users of a help-desk bot complain that it announces it is about to look something up and then goes silent. Tomasz, who maintains it, wrote the bot to treat any text from Claude as the finished answer.

The signal to check is the stop reason, the `stop_reason` field on a Claude API response. A response that requests tool calls stops with `tool_use`, even when it also contains a text block. In the baseline run of the Claude Cookbook's Programmatic Tool Calling tutorial (November 24, 2025), `claude-sonnet-4-6` wrote "Now let me get the Q3 expenses for all engineering team members:" ahead of eight tool calls, and the stop reason was `tool_use`. That Python agent, which called `client.beta.messages.create`, took the final answer only on `end_turn`. Tomasz can branch the same way:

```python
if response.stop_reason == "end_turn":
    ...  # extract the first text block as the final answer
elif response.stop_reason == "tool_use":
    ...  # run the tools, send the results, call the API again
else:
    print(f"\nUnexpected stop reason: {response.stop_reason}")
```